**Q: Are objectives written up as narrative paragraphs when Claude uses Anthropic's clinical-trial-protocol skill? That's what I was told.**

That is mistaken. The clinical-trial-protocol skill in anthropics/healthcare tells Claude to write Objectives and Endpoints, about 50 lines, as a table with three columns: Objective, Endpoint and Justification. The table holds 1 primary row, 2-4 secondary rows and, if applicable, 1-3 exploratory rows.

A consistency rule applies as well. The objectives and endpoints in this table must match exactly those in the protocol's Synopsis table and in its Statistical Analysis section. The table is produced in Step 2 of the skill's workflow, while the Statistical Analysis section is generated later, in Step 4.